**What the code exchange does and doesn't establish**

The code exchange is the Linked billing (beta) step in which your back end trades the authorization code at `auth.claude.com` for a connection ID and OAuth tokens. Its success means that the customer is linked. It doesn't mean that Anthropic can bill the customer's Claude organization, which is able to link earlier, for example before it has billing set up. Your product's message should therefore say that the customer is linked and avoid saying that billing is active.